**My before/after numbers from the Claude API usage and cost reports seem off. What should I check in the two queries?**

Check that both sides were read the same way:

1. Both come from the same API.
2. Both use the same bucket width, the time span each data bucket covers.
3. Both ends of each range fall on bucket boundaries.
4. `ending_at` is at or before a `data_refreshed_at` value you have already seen.

Pulling the "before" period from one API and the "after" from another, or mixing bucket widths, breaks the comparison. Also confirm that the traffic is attributable to your workload, because a shared API key can make the confirmation unusable.